Production shadow mode is step 10 in the agent playbook of Anthropic's forward deployed engineering (FDE) team. The agent runs on live cases alongside the current process, and its outputs are not acted on. Subject matter experts grade the agent and the current process on the same rubric. Agent errors are added to the golden dataset, the set of real eval cases, and hillclimbing (iterative refinement of the agent) continues. The playbook says shadow mode also builds confidence before go-live, measures cost and latency, and surfaces integration problems that never appear in a test environment.